**Two questions before touching the deploy button**

A translation bureau's developer is asked to "update the Claude connection" and has the deploy commands ready. Nobody mentioned how old the Claude Enterprise MCP tunnel is, or whether "update" means an edited setting or a newer version. Both answers affect where to begin.

First, open the tunnel's page in claude.ai. It is a research preview tunnel if any of these is true:

- The page shows a **Beta** badge.
- The page shows **Beta token**.
- The page has no **Connect tokens** section.

In that case, read Upgrading from research preview before deploying anything.

Second, ask whether this is a new release. If so, start at Upgrade to a new release, which verifies and prepares the release and then leads to the deployment steps. An ordinary edit to a tunnel that isn't a research preview needs neither detour.